Vector-database retrieval helps a Claude classifier cope with highly variable support tickets. The examples live in a dataset, and for a given query a similarity search retrieves the most relevant ones. This avoids the difficulty of fitting enough examples into a single prompt. The method has been shown to improve accuracy from 71 percent to 93 percent. A detailed walkthrough is in the classification recipe at https://platform.claude.com/cookbook/capabilities-classification-guide.